**Can someone give me the kubectl commands for swapping a bad setup token on a Helm install of the Claude Enterprise MCP tunnel?**

If the old Secret holds the wrong credential, record which one before you delete it, because that credential stays valid. Then recreate the Secret and paste the new setup token at the prompt:

```bash
kubectl -n mcp-tunnel delete secret tunnel-setup --ignore-not-found
(
  printf 'Setup token: '; read -rs TOKEN; echo
  [ -n "$TOKEN" ] && printf %s "$TOKEN" |
    kubectl -n mcp-tunnel create secret generic tunnel-setup \
      --from-file=setup-token=/dev/stdin
)
```

The Secret is created only when the token isn't empty, and `kubectl` then prints `secret/tunnel-setup created`. Substitute your install name for `mcp-tunnel` if it differs. Leave the separate `mcp-tunnel` Secret in place, since it can hold a certificate authority (CA) already on the tunnel. On research preview tunnels, use release 3.0.0 or later.